**Q: Our Sentry org enforces SSO. I suspect that's why my scheduled Managed Agent from Anthropic's Sentry triage quickstart gets rejected on every call. Plausible?**

Yes. According to the quickstart's `skill.md` in the claude-quickstarts repository, Sentry's hosted MCP server reads `Authorization: Bearer <token>` as a token from its own OAuth flow. That token is bound to the user who approved it and inherits that user's standing in the org. Organizations that enforce SSO, or are otherwise restricted by policy, can reject it on every call.

The quickstart reports seeing this as 403s on Sentry's own org. It does not claim that every SSO org behaves this way, but it advises you to "assume any SSO org may behave this way until a manual run proves otherwise."